**Earlier cloud behavior of `disableSideloadFlags`**

`disableSideloadFlags`, the managed Claude Code setting that rejects flags such as `--mcp-config`, was stricter with cloud sessions in older versions. Before v2.1.239, a server-delivered `--mcp-config` blocked a cloud session from starting. Before v2.1.268, the two places where cloud sessions drop server-delivered MCP entries, at startup and during mid-session updates, both removed a Claude Tag session's Slack tools too.